**Converting Claude's coordinates to positions on a PDF page**

*What scale factor maps Claude's boxes onto my PDF? I want to highlight tables in the original document, and I assume there's a fixed DPI I can plug in.*

No dependable factor is available. With Claude's PDF support, each page is rasterized (turned into a pixel image) on the server at dimensions you don't control, so the coordinates can't be reliably mapped back onto the page.

Move the rasterizing into your own pipeline. Render each page to an image, resize that image to the size Claude would process on your model's resolution tier, and upload the image instead of the PDF. The returned coordinates then match the image you hold one-to-one, and you know how that image relates to the page because you rendered it.